**Q: I've never used FullEnrich, but I gather it finds people's work emails and phone numbers. Surely I'd have to sign up for an account before asking them to delete my details?**

You don't need one. FullEnrich, the B2B contact plugin in the Claude marketplace, says no FullEnrich customer account is required to request opt-out or deletion. Individuals have two routes. One is the Do Not Sell My Information page at https://fullenrich.com/optout, and the other is contacting support@fullenrich.com.

FullEnrich says it handles these requests directly. In response to a deletion request, it says it removes the personal data that it holds.